Pacific Community Ventures (PCV), a community lender that also conducts research, faced a tradeoff between reach and depth. A multiple-choice survey could reach hundreds of clients at once, but it reduced their answers to checkboxes. One-on-one conversations captured real depth, yet they reached only a handful of people. Chief Data Officer Sachi Shenoy described the problem in PCV's Claude case study: "We could send standard surveys out at scale, but you don't get into the real nuance."